# Code review: a pagination attempt against List Federation Rule Workspaces

**Change under review:** a shell script that calls the Claude API endpoint List Federation Rule Workspaces, which lists the workspaces where a federation rule is enabled. `TOKEN` holds an OAuth access token with the `org:admin` scope. The author runs this request in a loop, feeding each response's `next_page` into `CURSOR`:

```bash
curl "https://api.anthropic.com/v1/organizations/federation_rules/$FEDERATION_RULE_ID/workspaces?limit=100&page=$CURSOR" \
    -H 'anthropic-version: 2026-10-21' \
    -H "Authorization: Bearer $TOKEN"
```

**Comment 1: `limit=100` does nothing.** The parameter is described as the number of results per page, with a default of 20, a minimum of 1 and a maximum of 100. The value is within range and will be accepted, but it changes nothing, because this endpoint sends back every workspace enablement in one response.

**Comment 2: `CURSOR` never gets a real value.** The `page` parameter is meant to be an opaque cursor string copied from an earlier response's `next_page`. Here it is accepted and ignored, and `next_page` is always `null`, so no cursor exists to copy.

**Comment 3: the response shape is misleading if read alone.** The returned object has two members: `data`, an array of `FederationRuleWorkspace` objects, and `next_page`, whose type is string or null. The type permits a string, yet this endpoint never returns one.

**Requested change:** drop the loop and both query parameters, then process `data` once.

```bash
curl https://api.anthropic.com/v1/organizations/federation_rules/$FEDERATION_RULE_ID/workspaces \
    -H 'anthropic-version: 2026-10-21' \
    -H "Authorization: Bearer $TOKEN"
```